# Design note: evidence and oversight in a support agent

The customer-support breakout in Anthropic's agent-sdk-workshop repository uses ticket T-1050 to show how system prompt wording shapes an agent's decisions. In that ticket, a customer whose account is past due wants one of two $149 charges refunded as a duplicate.

**Problem.** A prompt that offers only "be helpful" names no investigation steps. The breakout's agent reads such a prompt as "give the customer what they asked for," and here the customer asked for a refund that isn't owed.

**Decision 1: point the agent at documented answers.** An explicit instruction to search the knowledge base brings the agent to `kb-duplicate-charges`. According to that article, two charges on a past-due account are almost always a catch-up payment plus the current one, and the dates need a look before anyone calls it a duplicate. The agent then has grounds to question the customer's description.

**Decision 2: require a written rationale.** The starting prompt tells the agent to add a note explaining its reasoning when a ticket involves account changes, refunds or engineering work. On T-1050 the effect is that the agent records why it declined to refund. A human reviewer can read the note and verify the decision.

**Experiment: add a second check.** The breakout's validation checklist includes adding a sub-agent named `verifier`, a secondary agent alongside the main one. The question to answer is whether it catches anything that the main support agent missed. The checklist gives no expected result for this item, so participants run it and observe.